Before touching any code, an engineer on a beekeeping advice app wants to see how much earlier reasoning Claude Fable 5.1 loses when the app strips its per-turn hive-status reminder from old messages. Her first idea is a temporary flag in the live service.

Arm 2 of the three-arm protocol for preserved thinking on the Claude API gets this measurement without changing the live service. Preserved thinking ties each thinking block to the conversation before it, so a stripped reminder invalidates later blocks. With `drop_block`, the API discards that reasoning instead of failing the request.

For Arm 2 she leaves the harness exactly as it is, sets `drop_block` in the eval runner's configuration and never in production code, and runs the eval's frozen inputs. The runner records `input_transformations`, the entries identifying dropped blocks, for every response. Those records are then joined to each conversation's score and token usage.